The wrong spreadsheet went into a wedding venue directory's bulk job: Claude is now writing blurbs for last year's listings. The developer stops the local Python script, then wants to call off the submitted work itself.

A job submitted through the Message Batches API, which handles Messages API requests asynchronously, is stopped with `cancel` in the Python SDK. Anthropic's example passes a single argument, the batch ID:

```python
import anthropic

client = anthropic.Anthropic()

cancelled = client.messages.batches.cancel(message_batch.id)
print(f"Status: {cancelled.processing_status}")  # "canceling"
```

In this snippet `message_batch` is the object that `client.messages.batches.create()` returned at submission. The call hands back a batch object, and its `processing_status` reads `"canceling"`. Any check the developer writes on that returned object should compare against that exact string. When results are read later, a result whose type is `"canceled"` marks a request that was canceled.